Grace, a sales analyst, wants booking reports and intake-form answers from Zoom's appointment tool pulled into a dashboard. Her engineer has worked with Zoom Rooms before and starts drafting permissions that end in `:master`.

Zoom Scheduler follows a different pattern. In the Zoom plugin's granular OAuth scopes reference, kept in Anthropic's `knowledge-work-plugins` repository, the Scheduler scopes (permission strings for API endpoints) begin with `scheduler:`. Each endpoint is listed with an unsuffixed scope and an `:admin` variant, and no `:master` variant appears. The two calls that Grace needs are:

| Endpoint | Scopes |
|---|---|
| Report analytics | `scheduler:read:analytics` or `scheduler:read:analytics:admin` |
| get routing response (Routing Forms) | `scheduler:read:routing` or `scheduler:read:routing:admin` |

The engineer should drop the `:master` drafts and choose between the plain form and the `:admin` form for each endpoint.